Draft-07 output can slip into the tool schemas of the healthcare documents server without any warning, even though those schemas must be JSON Schema draft 2020-12. An array-form `items` points to `z.tuple([...])` in the zod definition, and `z.array().length(n)` fixes it. A `type: [...]` points to `z.union([...])` or `.nullish()` applied to primitives, and the remedy is `.optional()` or a single type. Both idioms and both fixes are named in the contracts `verify` skill of the anthropics/healthcare repository.